**Is there an infrastructure-as-code option for Claude Tag, or does every Slack channel have to be configured by hand?**

There is one. The `anthropics/anthropic` Terraform provider has resources for Claude Tag channels, Slack workspace settings and Bundle targets, so that configuration can be kept in Terraform files. Eligibility is the limit: the Claude Tag API is in beta and is available to Claude Enterprise organizations only, and that restriction carries over to Terraform. An organization that isn't a Claude Enterprise organization can't use these resources, and a Claude Console organization is a separate thing that doesn't count as one. Each resource's arguments and attributes are listed in the Terraform Registry under `anthropics/anthropic`.